**`sandbox.filesystem.allowWrite`: type, scope, and default**

Claude Code's `sandbox.filesystem.allowWrite` key takes an array of path strings written with the sandbox path prefixes: `/` for an absolute path, `~/` for the home directory, and `./` or no prefix for a relative path. It can go in any settings file (user, project, local, or managed), with limits on project and local settings. It is unset by default, which leaves sandboxed commands with the default write access. This example lets a build write under `/tmp/build` and lets `kubectl` update your kubeconfig:

```json
{
  "sandbox": {
    "filesystem": {
      "allowWrite": ["/tmp/build", "~/.kube"]
    }
  }
}
```